**I left my employer's Claude organization, and Claude Desktop on my home computer still refuses my personal account. Is it locked forever?**

No. What you describe fits the block that an organization sets with the **Block other accounts after a member signs in** switch in its Enterprise Admin Console, which also applies on personal devices. That block expires without any action. It ends at the first app start about 30 days after a user last used Claude Desktop on the device while signed in to the organization that set it.

The count runs from that last signed-in use. If you don't want to wait, sign out of the organization, quit Claude Desktop, and delete `saved-org-lock.json` from the application data directory.